**I'm new to agent security and wondering whether Anthropic's Zero Trust framework says anything about regulated sectors. What does it claim to do for them?**

It does address them. Anthropic's guide "Zero Trust for AI agents" refers to regulated industries, including healthcare, finance, and government, and says its framework does three things for them. It verifies agent actions, it grants minimum necessary permissions, and it contains damage when compromise occurs. One caveat applies: Anthropic offers the guide as a framework for an organization's own evaluation, reflecting its current thinking on agent security architecture. The guide is not legal, compliance, or security assurance for any particular environment.